TypeScript projects that have Zod 3.25.0 or higher can describe a Claude tool's input as a Zod object and get type safety and validation from it. Of the two ways to define tools for the Anthropic TypeScript SDK's beta tool runner, this is the recommended one.

```typescript
import { betaZodTool } from "@anthropic-ai/sdk/helpers/beta/zod";
import { z } from "zod";

const getWeatherTool = betaZodTool({
  name: "get_weather",
  description: "Get the current weather in a given location",
  inputSchema: z.object({
    location: z.string(),
    unit: z.enum(["celsius", "fahrenheit"]).default("fahrenheit")
  }),
  run: async (input) => JSON.stringify({ temperature: "20°C", condition: "Sunny" })
});
```

The helper accepting `name`, `description`, `inputSchema`, and `run` is `betaZodTool()`.